**Q: I've made plenty of these for listed companies, but my next target is privately held. I'm guessing the bottom-right quadrant changes in that case?**

It does. In the fsi-strip-profile skill from the investment-banking plugin of Anthropic's anthropics/financial-services repository, the content of the bottom-right quadrant on a strip profile's first page depends on whether the company is public or private.

For a public company, the skill has Claude show a one-year stock price chart along with the top shareholders. For a private company, the quadrant holds recent developments or the ownership and M&A (mergers and acquisitions) history. The skill's layout diagram labels this space "Stock/Recent Developments" and places it at x=5.0, y=3.7 inches.